**How to draw a data map for a Legacy ZDR organization**

A data map lists each place where prompts, outputs or related records may come to rest. Legacy zero data retention (Legacy ZDR) keeps prompts and responses from being stored at rest after the API response returns, except where needed to comply with law or combat misuse, but it does so only for covered usage. Four entries are easy to leave off the map.

1. **Agent session transcripts.** Claude Managed Agents is a stateful resource and is not covered. Record that transcripts persist until you delete them, and name who performs the deletion. For self-hosted Claude Managed Agents, the exception, record your own storage as the location, since you store the transcripts yourself.
2. **Developer experiments.** Mark all Claude Console usage as outside Legacy ZDR. That includes prompts run in playground.
3. **Coding tool telemetry.** Claude Code is covered when it runs with API keys from a Commercial organization, meaning one under Anthropic's Commercial Terms of Service as opposed to a consumer Claude account. Check whether metrics logging is enabled. If it is, add a line for productivity data such as usage statistics, which is exempted from Legacy ZDR and may be retained.
4. **External services.** Give every third-party website, tool or integration its own row. Legacy ZDR does not cover the data they process. Review each service's data handling practices and note whether it has a similar offering, as some may.